Reusing a service account from another project looked like a time-saver for a bakery chain's production-planning agent. The installer obtains its token successfully, then the very next API call comes back `403`.

The installer is the setup component for MCP tunnels on Claude Platform (research preview), and it calls the Tunnels API after exchanging an OIDC JWT through a federation rule. Because the exchange worked, the cause lies in permissions, and there are two candidates. The rule's scope may not include `workspace:manage_tunnels`, or the rule's service account may not be a member of the tunnel's workspace. A borrowed account can easily fall into the second case. To clear the error, set `workspace:manage_tunnels` in the rule's scope and add the service account to the workspace that holds the tunnel.